# Code review: describing who resolved a spend limit increase request

This Python helper formats SpendLimitIncreaseRequest objects from the Claude Enterprise Admin API, which is in public beta for Enterprise organizations with usage credits enabled. Such an object (`type` `"spend_limit_increase_request"`, `id` prefixed `slir_`) is a member's request for a higher usage credit limit.

```python
def describe(req):
    who = req["resolved_by"]["name"]
    spent = req["spend_summary"]["period_to_date_spend"]
    return f'{req["id"]}: {req["status"]} by {who}, spent {spent}'
```

**`resolved_by` can be `null`.** It is `null` while `status` is `pending` (as is `resolved_at`), when the resolving admin's account has since been deleted, and when Anthropic support resolved the request.

**It isn't always a person.** An admin acting in claude.ai appears as a `user_actor`, including auto-resolution from raising a seat-tier limit, enabling usage credit billing or raising the member's limit. Resolution through the Admin API appears as a `scoped_api_key_actor`, which carries `scoped_api_key_id` (prefixed `apikey_`) instead of a name. That key may have been deleted or revoked, so treat the ID as historical and tolerate failed lookups.

**`name` is nullable.** On a `user_actor`, `name` is `null` for a deleted account or an unset name, and `email_address` is `null` for a deleted account. `user_id`, the value that `actor_ids[]` accepts, is the fallback.

**`spend_summary` is conditional.** It is always `null` once `status` is `approved` or `denied`, and it may be `null` while pending if it couldn't be computed.

```python
def describe(req):
    by = req["resolved_by"]
    if by is None:
        who = "none recorded"
    elif by["type"] == "scoped_api_key_actor":
        who = by["scoped_api_key_id"]
    else:
        who = by["name"] or by["user_id"]
    summary = req["spend_summary"]
    spent = summary["period_to_date_spend"] if summary else "n/a"
    return f'{req["id"]}: {req["status"]}, resolver {who}, spent {spent}'
```